Claude can process and summarize vast amounts of legal documents rapidly, which significantly reduces the time and cost of document review. Done manually, large-scale review can be both time-consuming and expensive. Three tasks where this capability is particularly valuable are due diligence, contract analysis, and litigation discovery, because efficiency is crucial in each of them.